**Parent span `summarize_issues` is missing from my output**

*I start an activity around `client.Beta.Sessions.Events.Send` in C#. The Anthropic SDK's spans print, but mine doesn't. My provider adds only `com.anthropic.sdk.csharp*`. What does a complete version look like?*

Your own source has to be added to the OpenTelemetry tracer provider too. The name passed to `AddSource` matches the name given to your `ActivitySource`, the .NET object that starts your spans:

```csharp
using var tracerProvider = Sdk.CreateTracerProviderBuilder()
    .AddSource("com.anthropic.sdk.csharp*")
    .AddSource("MyService")
    .AddConsoleExporter()
    .Build();

var source = new ActivitySource("MyService");

using (source.StartActivity("summarize_issues"))
{
    // parameters holds a user.message event.
    await client.Beta.Sessions.Events.Send(session.ID, parameters);
}
```

The call, which is under the SDK's `Beta` namespace, runs inside the `using` block. As a result, `summarize_issues` contains the SDK span, which contains the API span.